**Capacity plan: three nightly jobs sharing the Claude Enterprise Analytics API**

A platform team schedules three jobs against the Claude Enterprise Analytics API, which reports engagement, adoption, and cost data for Claude Enterprise organizations. The team estimates 400 requests for a cost export, 300 for a usage export, and 200 for user activity.

*First proposal.* Give each job its own Analytics API key and start all three at midnight. This gains nothing, because the rate limit belongs to the organization and not to a key. The default is 60 requests per minute, shared across every endpoint of this API.

*Arithmetic.* The jobs total 900 requests. At 60 per minute, the combined run needs at least 15 minutes no matter how many keys are involved. The team routes all three jobs through one shared throttle. If 15 minutes ever becomes too slow, the next step is a conversation with the Anthropic account team about adjusting the limit.

*Request shape.* One request can filter on several products. A list parameter uses bracket notation and is repeated for each value:

```
products[]=chat&products[]=claude_code
```

*Restarts.* The plan reserves slack for repeated pages. On the cost and usage endpoints, a pagination cursor (the marker that fetches the next page) works only with the query that issued it. Changing `products[]`, `group_by[]`, `order_by`, the date range, or any filter and then sending the old cursor returns a 400 error. The job has to begin again at the first page with no cursor, and those pages draw on the same per-minute allowance. Each job therefore fixes its parameters before its first request.

*Shared client.* The throttle also attaches the `anthropic-version` header, which clients send on every request, including each follow-up page.